Formula escaping is a rule in the Google Sheets spec of the tabular-review skill, part of Anthropic's corporate-legal plugin. If a verbatim quote begins with `=`, `+`, `-` or `@`, it must be prefixed with a single quote (`'`) so that Sheets doesn't try to parse it as a formula. The spec calls this a real failure mode: a contract clause that starts "- The parties agree..." renders as a formula error without the escape.